A sales operations lead, Dev, built a small pipeline tool in Claude that uses Slack. He is happy for it to read his channels, but he doesn't want it using every Slack action, and he wonders whether he will have to say so on every visit.

The approval step for Claude artifacts (tools and pages Claude builds beside a chat) handles this. The first time an artifact needs a connected app, Claude shows which apps and tools it will use and asks Dev to approve them. He can turn individual tools off there, and his choice carries over to later uses of that artifact.

One case differs. If his organization sets a tool to "Needs approval," he is asked each time an artifact uses it, unless "Always allow" is offered and he chooses it. Connected apps in artifacts work on Pro, Max, Ultra, Team, and Enterprise plans, on web and desktop.